**Which marketplaces accept `POST /v1/organizations/plugin_marketplaces/{marketplace_id}`**

The Plugins API's `POST /v1/organizations/plugin_marketplaces/{marketplace_id}` writes a marketplace's default installation setting, the value that governs who can use its plugins when they lack an organization-wide setting of their own. It accepts any marketplace owned by the Claude Enterprise organization, both `manual` ones and those synchronized from a repository. Pointing it at a member's personal marketplace produces `403`. On success the response is the marketplace object. Plugins without their own setting then show the default in `organization_installation_preference`, and so do plugins that join the marketplace afterwards. The Enterprise Admin API key needs the `write:plugins` scope.